# When to leave the `ant` worker's defaults alone

Four flags of the `ant` CLI worker for self-hosted Claude Managed Agents (beta) have defaults. For each one, this guide gives the case for keeping it and the case for changing it.

**`--workdir`, default `.`** Keep it if the directory you launch from is where skills should be downloaded and where tools should read and write files. Otherwise, name another directory and make sure it exists before the worker starts.

**`--max-idle`, default `60s`.** This is how long the worker waits on an idle session. When the time runs out, `ant beta:worker run` exits, while `ant beta:worker poll` proceeds to the next work item. Lengthen it when you want the worker to wait longer, or pass `0` for no timeout. Sessions that pause with a `requires_action` stop reason are no reason to raise it, since that idle time isn't counted.

**`--max-concurrent-calls`, default `1`.** Keep it when a session's tool calls should run one at a time. A higher number lets them run concurrently, following the same rules as in the SDK, and `-1` lifts the cap.

**`--log-format`, default `text`.** Switch to `json` when the output feeds structured log ingestion.

Placement matters for two of these flags. `--on-work` makes the poller call your script for each claimed work item, and a poller started that way ignores both `--max-idle` and `--max-concurrent-calls`. Put them on the `ant beta:worker run` command that the script starts:

```bash
ant beta:worker run --max-idle 0 --max-concurrent-calls 2
```